Reprocessing an ever-longer prefix on each pass of the agentic loop is avoidable when Claude runs several web searches, web fetches or code executions inside one Claude API request. Provided prompt caching is enabled, which means one or more `cache_control` markers are already in the request, the API caches the prefix as it goes. It does so through an automatic breakpoint set on each server tool result ahead of the following iteration. With no marker present, that breakpoint is never added.